A Windows user of Claude Desktop on 3P who keeps hitting the same error in the broker's dialog while signing in to the local Microsoft 365 connector, and is never sent to the browser, may be missing the broker redirect URI in the app registration. The error in that case is `AADSTS50011`, and dismissing the dialog is handled as a cancellation, which does not trigger a fallback. Registering the URI resolves it. Switching `microsoftAuthBroker` to `disabled` forces browser sign-in, although device-based Conditional Access policies reject the resulting tokens unless the browser supplies the device identity.